**Claude Code just showed me "Claude wants to use your browser". I never asked for that. What happens if I say no?**

That install prompt appears when two things coincide: Claude needs your browser for the task at hand, and Claude Code can't detect the Claude in Chrome extension, which supplies its browser tools. You get three choices:

- **Install extension** opens the extension's install page and begins a guided setup.
- **Not now** lets the task carry on without browser tools. Claude Code may ask again in a later session.
- **Don't ask again** suppresses the install prompt in future sessions.

Declining doesn't close the door. You can add the extension later and start the CLI with `claude --chrome` to get browser tools.